A real-estate site writes property descriptions with the Claude API from a workspace that has its own token cap. During a listing rush, the logged token ceiling in the responses is lower than the organization's figure, and the developer suspects a bug.

The headers are working as designed. These three show the most restrictive limit currently in effect:

```
anthropic-ratelimit-tokens-limit
anthropic-ratelimit-tokens-remaining
anthropic-ratelimit-tokens-reset
```

If the workspace's per-minute token limit has been exceeded, they contain the workspace per-minute token rate limit values. If workspace limits do not apply, they return the total tokens remaining, where total means input tokens plus output tokens.

The same header names can therefore describe different limits. For a view of input and output on their own, the developer reads the `anthropic-ratelimit-input-tokens-*` and `anthropic-ratelimit-output-tokens-*` headers.